Subagents, MCP servers and custom skills were the three components listed next to Claude and Google Cloud for constructing a feedback app in a live build. That combination of five named elements comes from the description of a Code with Claude session, which set out what the build would use. The session in question was "Building with Claude on Google Cloud."